With 25 frozen production requests, a developer can decide whether one Claude API cost change stays, as long as the trials are repeated until the result stands clear of noise. If a single request passes under one configuration and fails under another, that alone settles nothing. The same 25 requests fall short for moving production traffic to the final configuration. That step, the production cutover, calls for the published bar of roughly fifty cases, each configuration run for five trials or more.